An appliance-troubleshooting chatbot reads manufacturers' support pages, some of which pack every model's instructions into one endless page. The prompt currently begs the agent to "read only what you need," which does nothing about what arrives. Claude Managed Agents has a setting for this on the `web_fetch` tool: `max_content_tokens`, a positive integer that caps the fetched text entering the agent's context.

```json
{
  "type": "web_fetch",
  "name": "web_fetch",
  "enabled": true,
  "max_content_tokens": 50000
}
```

This entry goes in the `configs` array of `agent_toolset_20260401`; in the Console it is edited in the agent's **Raw** view. The cap has an exception that matters for this product: it covers text content only. Binary content is not capped, so a manufacturer's manual fetched as a PDF is not limited by `max_content_tokens`. The setting does not apply to `web_search`.